# Procedure: walking the Claude model and effort ladder

This procedure finds the cheapest combination of Claude model and `effort` level that still meets a quality bar. It needs an eval, which is a fixed set of tasks with a pass threshold. The Claude Cookbook's cost optimization guide of August 9, 2026 used ten insurance claims and a bar of 10/10.

`effort` is the Claude API parameter that scales the thinking and tool-use tokens a model spends. It moves first because lowering it trims output tokens and turns on the same model with capability intact, whereas a new model string changes the per-token price and the intelligence ceiling together.

1. Run the eval on the baseline model and record pass rate and cost per task.
2. Lower `effort` one level and run the eval again.
3. If the eval still passes at `low`, drop one model tier and reset `effort` to `high`.
4. Repeat, and keep the cheapest configuration that clears the bar.

The guide's ladder, run with two trials per rung, looked like this in Python, where the constants hold model strings:

```python
rungs = [
    (OPUS, "high"), (OPUS, "medium"), (OPUS, "low"),
    (SONNET, "high"), (SONNET, "medium"), (SONNET, "low"),
    (HAIKU, None),
]
```

The last rung has `None` because Haiku 4.5 takes no `effort` parameter. Opus and Sonnet, as of that guide, accept `low` through `max`. The levels `xhigh` and `max` exist but were left out for simplicity.

State the level on every rung that supports one. `high` is the default on the Opus and Sonnet models in that guide, but defaults vary from model to model.